A general counsel at a logistics company once inherited a sprawling technology policy that nobody read. Now she needs rules for staff use of AI and wants to avoid the same result.

The policy-starter skill, from the ai-governance-legal plugin in Anthropic's claude-for-legal repository, addresses this by settling scope before writing. It tells Claude to run a scope interview and not to skip to drafting. The interview covers three things: which sections the policy needs, who the audience is, and what the deployment context is. The skill's reasoning is stated directly: "A policy that tries to cover everything covers nothing."

Claude is told to ask what sections the policy needs and let the user pick. She chooses, and only then are her chosen sections built, each with `[review]` flags marking the choice points for an attorney.